**Runbook: reproducing a reported bug from a saved Claude Haiku 5.5 conversation**

Use this procedure when a user reports a bad answer and you want to send the stored conversation to Claude Haiku 5.5 again. Adaptive thinking is on by default for this model, so the saved assistant turns may contain thinking blocks (content blocks whose `type` is `thinking`) even if the original requests never mentioned thinking.

**Step 1. Find the producing account.** Look up which account ran the original conversation. A Claude Haiku 5.5 thinking block is usable by exactly two kinds of account: that one, and any account linked to it.

**Step 2. Compare it with the account you debug in.** If they are the same, the restriction has no bearing on your replay. It matters in a single situation, which is sending a stored conversation through a different account.

**Step 3. Replay through the producing account.** An unrelated account, such as a separate sandbox with no link to production, cannot use the blocks. This Python check, written against the application's own records, catches the mismatch early:

```python
def can_use_thinking_blocks(produced_by, replay_account, linked_accounts):
    return replay_account == produced_by or replay_account in linked_accounts
```

Here `linked_accounts` holds the accounts linked to `produced_by`.

**Step 4. Leave earlier turns unchanged.** Editing them invalidates the thinking blocks, so only append.

**Step 5. Read token figures with the model in mind.** The account rule is one behavior change from Claude Haiku 4.5, and token counting is another. If the bug report compares usage with a Claude Haiku 4.5 run, expect the same text to count as approximately 30 percent more tokens on Claude Haiku 5.5, more or less depending on content.